# Turning off mouse-wheel acceleration in Claude Code fullscreen mode

Someone who runs Claude Code in fullscreen mode and would rather the mouse wheel scroll without acceleration has had a way to switch it off since June 12, 2026. The release of that date numbered 2.1.174 introduced an option for disabling mouse-wheel scroll acceleration in fullscreen mode. The option is a setting called `wheelScrollAccelerationEnabled`.